**Why does a timeline tool care about privilege? It's only pulling out dates.**

The dates and events come out of documents, and the `/chronology` skill in Anthropic's claude-for-legal repository points out that those documents are often privileged. It names four kinds of protection: attorney-client, work product, common interest and joint defense. According to the skill, in-house matter files are often privileged by default. It adds that eDiscovery productions often contain privileged or unreviewed material, especially rolling productions and common-interest productions. This is the background for the skill's privilege gate, which asks how the sources were screened before Claude extracts any events.